**Same review on a laptop and on the cron host**

A scheduled agent tested on a laptop should act no differently once a cron job runs it on another machine. Two things could vary between hosts: filesystem settings, and MCP servers configured for the machine or account, whose tool definitions would otherwise enter every request. The Claude Cookbook's scheduled repository reviewer, built on the Claude Agent SDK for Python, shuts out both. An empty `setting_sources` list handles the settings, and `strict_mcp_config` set to `True` handles the MCP servers.

```python
options = ClaudeAgentOptions(
    setting_sources=[],
    strict_mcp_config=True,
)
```